Each morning, a script copies trail-closure notices into the prompt of a hiking-guide chatbot, and it breaks whenever a park redesigns its site. The developer, who works in Java, would rather let Claude look things up on the web.

Claude Platform's web search tool covers this, and in the Anthropic Java SDK it needs no beta endpoint. The request goes through `client.messages()`, and the tool classes live in `com.anthropic.models.messages`. The choice of class depends on the model and on where it is hosted:

- `WebSearchTool20260318` is the variant with dynamic filtering, for Claude 4.6 and later models, Fable and Mythos included.
- `WebSearchTool20250305` is for older models, for Vertex, and for Foundry deployments hosted on Azure.

The hiking bot calls a Claude 4.6 model directly through the Claude API, so it imports the newer class.

```java
import com.anthropic.models.messages.WebSearchTool20260318;
```